`file_utils.py` holds the Files API helper functions for the Skills Cookbook in anthropics/claude-cookbooks. Edits made to this file are not reflected in a notebook that is already running. The cookbook's guide, skills/CLAUDE.md, offers two remedies: restart the kernel, or reload the module in place with `importlib`.

```python
import importlib
importlib.reload(file_utils)
```